**Q: Summarizing my meeting thread versus analyzing my data. Does discernment-nudge treat them the same?**

It treats them differently. The discernment-nudge skill in Anthropic's anthropics/skills repository tells Claude to skip its follow-up questions when summarizing, reformatting or extracting action items from the user's own document, thread or notes. You have the original and can judge whether Claude matched it. A question like "is the Friday deadline firm?" belongs to the people in that thread. If Claude is unsure its summary is faithful, it should say so in the answer. Analyzing or interpreting data you supplied, as in "what trends do you see?" or "is this difference real?", is different, because there the questions concern Claude's interpretation rather than your material.